Harness Changes is the panel of the claude-api skill's eval report that explains how a non-baseline variant (`v1`, `v2` and so on) of a Claude app was modified. It draws on two files in the variant directory. The rationale, meaning what changed and why, comes from `change.md`. The diff view comes from `change.patch`. When `change.md` is absent, a reader sees that a metric moved but has no account of the cause.